The HTML artifact described by the algorithmic-art skill in anthropics/skills is one file that holds everything the artwork needs: p5.js loaded from a CDN (content delivery network), the generative algorithm, the parameter controls and the UI. It is meant to work immediately in claude.ai artifacts or in any browser, with no setup. The skill marks a strict rule as critical: "No external files, no imports (except p5.js CDN). Everything inline."